`setNextParams()` replaces the parameters that the Java SDK's tool runner uses for its next iteration. The tool runner is a beta helper that automates the tool-calling loop on the Claude API. Called inside the loop, the method also makes the runner skip its automatic append to the message history. The message that was just yielded is discarded, and your new parameters are sent unchanged. Its counterpart, `runner.params()`, reads the current parameters and makes a starting point for the replacement.

```java
runner.setNextParams(runner.params().toBuilder()
    .maxTokens(2048)
    .build());
```